**Two feature requests, one SDK upgrade**

Daniel supports two internal teams from a shared .NET library. The chat team wants to try another way of displaying Claude's thinking, and the IT team wants to call organization-level endpoints without the raw HTTP wrapper they wrote. The library is on version 12.42.0 of the Anthropic C# SDK.

Version 12.43.0 (2026-08-26) covered both requests. It added the `updates` thinking display mode, released as a beta, and it added support for Organization API endpoints. It also filled in missing `anthropic-beta` values.

Daniel moves the library to 12.43.0 or later and tells the chat team that `updates` arrived as a beta feature. For the IT team, a later milestone is relevant: version 12.52.0 (2026-09-30) reported that the Organization API endpoints were generally available.